**Q: Do dependencies need upgrading for Claude Sonnet 5.6, or is editing the model string the whole job?**

The string is often only part of it. Two kinds of dependency may need a newer release.

The first is the SDK. If your code refers to models through SDK constants, the constant for Claude Sonnet 5.6 comes with the latest version of your SDK, so update to it.

The second is any framework or gateway that sits between your code and the Claude API and adjusts requests according to the model ID. It needs a release that recognizes `claude-sonnet-5-6`. One that doesn't know the ID might send settings that Claude Sonnet 5.6 rejects, such as `temperature` or a thinking budget, and a request carrying those can return a 400 error.